**Stopping updates of marketplaces that users added outside Code**

To keep Claude Desktop on third-party (3P) from updating the plugins of marketplaces that users added outside **Code**, Claude Code's `DISABLE_AUTOUPDATER` is the wrong tool, because these updates continue with it set. They come from the **Sync automatically** switch, which exists from version 20.12914.0. An administrator ends them with a Claude Desktop key, either `userPluginMarketplacesEnabled` as `false`, `disableAutoUpdates` as `true`, or `disableNonessentialTelemetry` as `true`. Once a key has stopped them, a user's `FORCE_AUTOUPDATE_PLUGINS` can't restart them.